Restructuring an agent loop on the Claude API might shave seconds off a task or add them. Adjusting a display setting might postpone the first text a user sees. Caching might help by an amount too small to detect. Since even changes that look harmless can disappoint or backfire on a given workload, each needs a quality eval and a timing measurement. The principle is that no latency lever is free.